**Getting a company domain into verification for Claude SSO**

Proving domain ownership for Claude single sign-on (SSO) starts with two stages: adding the domain, then launching its verification. Both take place in the Domains section of Claude's Organization and access page, or Identity and access in Claude Console.

1. Click "Add or edit domains."
2. Type the domain or domains into the "Update organization email domains" modal and click "+".
3. Click "Save."
4. Click "Verify" beside the newly listed domain.
5. Type the domain into the text box, then click "Continue."